A developer whose tool answers with `tool_reference` blocks should hold the call's first result until the tool is done. In the Claude Messages API, the valid answer is a single final result with those blocks and nothing beside them. Two 400 errors mark the two ways to get this wrong. Extra content in the final result produces `cannot be mixed with other content`. Sending the blocks early, in a first result with `status: "running"`, produces ``a `tool_result` that holds a `tool_reference` block``.